**Go/no-go gate: may the AWS KMS key for Claude CMEK be created yet?**

Customer-managed encryption keys (CMEK) allow an organization to use its own AWS KMS key in Claude Platform or Claude Enterprise. Walk through these gates before anyone creates the key. A "no-go" means stopping until the item is resolved.

**Gate 1: right procedure.** Look at the Claude Console sidebar. It is a no-go if **Account managed by AWS** appears there, because such an organization follows CMEK on Claude Platform on AWS in place of the standard AWS KMS steps.

**Gate 2: organization state.** All three of these must be true:
- CMEK is turned on for the organization.
- The Compliance API is on.
- Anthropic has granted approval for Access Transparency.

**Gate 3: the right person in Claude.** Claude Platform calls for an Organization Admin. Claude Enterprise calls for an Owner or a Primary Owner.

**Gate 4: feature impact (Claude Enterprise only).** CMEK switches off some Claude Enterprise features and alters others. Proceed only when the team knows which features those are.

**Gate 5: organization ID in hand.** The key policy needs the Anthropic organization ID. Someone should have copied it either from the **Organization and access** page under **Organization settings** in claude.ai, or from the Claude Console's Organization page at https://platform.claude.com/settings/organization.

**Gate 6: network rules.** Ask whether AWS KMS access is restricted by IP address. If it is, the gate opens only after Anthropic's outbound IP addresses are allowed.